The engineering plugin in `anthropics/knowledge-work-plugins` provides six slash commands. Each is an explicit workflow, meaning the user starts it by typing the command. They are `/standup`, `/review`, `/debug`, `/architecture`, `/incident` and `/deploy-checklist`. A command can be followed by details of the task, as in this example for debugging:

```
/debug Users are getting 500 errors on the checkout page
```